Choosing between two Claude models on fast mode price alone settles nothing when both charge $16 USD per million input tokens and $80 USD per million output tokens. That pair is Claude Mythos 5.2 and Claude Fable 5.2. A job that reads 500,000 tokens and writes 100,000 tokens at fast speed costs $8 plus $8, or $16 USD, on either one before other multipliers. If the job runs on Claude Models on Google Cloud (Google managed), look up Google Cloud's price instead, as Google Cloud decides fast mode pricing on that platform.